The onboarding screen of a warehouse forecasting app turns green as soon as a customer connects their Claude organization. One new customer shows green, yet every request charged to them fails.

The app uses Linked billing (beta, part of Claude Platform OAuth), which charges Claude API requests to a customer's own organization. A likely cause is that this customer is billed through a cloud marketplace: AWS, Google Cloud, or Azure. Such an organization gets refused at one of two points, either during the link attempt or on each request billed to it. A finished link is therefore no proof that it can be billed. Subscription-only organizations behave differently, because they can't link an app in the first place. The developer should confirm how the customer pays Anthropic and, if it's through a marketplace, send the requests with `bill_to` set to `self`.